Aiko, a TypeScript developer, wants to help move the rebuilt Model Context Protocol (MCP) inspection tool onto the second major version of the protocol's TypeScript library. She looks for a task to pick up and wonders why that upgrade is waiting.

The MCP Inspector V2 Working Group does plan to adopt MCP TypeScript SDK V2 inside Inspector Core, the shared-code layer beneath the Web, CLI and TUI (terminal UI) Inspectors, once that SDK version is available. The charter adopted on 2026-04-11 listed the work item as Blocked, gated by the TypeScript SDK Working Group, with Bob Dickinson as its owner. The timing depends on that other group's delivery schedule, and SDK maintenance is outside the Inspector V2 group's scope. In the meantime Aiko could look at items listed as In Progress, such as the Web Inspector UI.